**If I hook Claude up to Zoho CRM, it can only look things up, right? I'd still go into the Zoho screens to change anything?**

No, the connector goes beyond lookups. Its listing in the Claude marketplace says the Zoho CRM connector gives Claude secure access to your CRM so that you can read it, update it, and configure it through conversation. The stated aim is to replace navigating screens and menus with plain-language requests. You could ask Claude to find a deal, change a value on it, or add a custom field, all within the conversation. What Claude may change is bounded by your own Zoho CRM role and permissions.